Priya configured Claude Code so that it would check with developers before any shell command. While pairing with a colleague, she noticed that his commands ran one after another with no question asked.

Her rule was a `permissions.ask` entry for `Bash` in the JSON on the Enterprise Admin Console's **Claude Code** page. If a developer sets `sandbox.autoAllowBashIfSandboxed` to `true`, a `Bash` rule with no pattern, such as `Bash` or `Bash(*)`, stops asking for sandboxed commands. Her colleague had done that in his own settings.

To keep the rule asking, Priya sets the same key to `false` in the console's JSON:

```json
{
  "permissions": { "ask": ["Bash"] },
  "sandbox": { "autoAllowBashIfSandboxed": false }
}
```

Claude Code applies `sandbox.autoAllowBashIfSandboxed` from this JSON when the value is `false`, and sandbox settings take effect when the sandbox is on.